The founder of a small tutoring startup wants to serve pupils of nine and ten, and she wonders how a model provider would respond to that age group. RileyBot's story offers one account. Adam Webster, architect of RileyBot, a K-12 learning assistant that runs on Claude, said: "Anthropic immediately had its trust and safety team evaluate and approve our use case, and they provided clear guidelines for working with students under 13." In his words, this "opened up a whole new generation of learners." Two steps made the difference in his telling: a review and approval of RileyBot's specific use case, and guidance on children under 13. This is Webster's description of RileyBot's own case, as quoted in Anthropic's customer story.